**Knowing for certain that a job is over**

A data team has an agent classify a year of support tickets in the background. Their script declares the job finished after a minute with no events, which sometimes fires during a pause.

Claude Managed Agents (beta) offers a definite signal. The job is a workflow run, meaning one execution of a program that the agent wrote to run many agents, and its end is reported by `workflow_run.status_ended`. That event is always the last of the run's `workflow_run.*` events, so the script can stop tracking that `workflow_run_id` once it arrives.

The event includes `result` (`Result` in C# and Go), which says how the run ended:

```json
{"type": "completed"}
```

Other results are `{"type": "stopped"}` and an `error` result carrying a type such as `timeout_error`. Replace the timer with a handler for this event.